A warehouse-management product runs its agent in one container per session, using an image whose entrypoint is `ant beta:worker run`. A new requirement arrives: the agent has to call the company's own stock-lookup function, served from inside the container.

For self-hosted Claude Managed Agents (beta), this is one of two cases that call for replacing the `ant` CLI entrypoint with one written against an SDK. The first is a sandbox that must serve custom tools, like the stock lookup. The second is a sandbox that needs non-default memory sync settings.

The new entrypoint constructs an `EnvironmentWorker`, the SDK's worker class, and calls the method that handles a claimed work item: `handle_item()` in Python, `handleItem()` in TypeScript or `HandleItem()` in Go. That method reads the same `ANTHROPIC_*` variables that a spawn script forwards, so the warehouse team's script can keep passing the same variables.